**My impression is that the analysis skills in Anthropic's bio-research plugin are all for single-cell data. Is that so?**

No. Three of the plugin's five analysis skills address other jobs. Nextflow Pipelines runs nf-core pipelines, with RNA-seq, WGS/WES and ATAC-seq named as the kinds it covers. Instrument Data Converter takes the output of lab instruments and converts it to Allotrope ASM format. Scientific Problem Selection is a systematic framework for choosing research problems. The two skills described specifically for single-cell data are Single-Cell RNA QC and scvi-tools. All five are listed by the plugin's `start` skill, which orients researchers who are new to the plugin.